A spreadsheet that triggers a macro or exfiltrates data via DDE when opened in Excel amounts to a supply-chain attack on the user, in the words of Anthropic's corporate-legal plugin. Because of that risk, neutralizing cell text that could be read as a formula is mandatory for the tabular-review skill. Its Excel Output Spec calls this formula injection defense and states that it cannot be treated as optional.